**What to put in the email after a bare refusal**

A choir-management nonprofit uses Claude in Azure for its staff's rehearsal planning. Volunteer admin Helga watched the access check succeed and then got a one-line refusal that named no cause. She has started listing Azure settings to change one by one.

The line was "This subscription couldn't be linked", which Claude Platform's Verification Portal can show after it has verified access to an Azure subscription. Helga can drop her list, because the setup in Azure should be left as it is once access is verified.

The action for this message is to contact the account team and give them the subscription ID. Adding the organization's name and the exact message text to the request covers the other details that Anthropic asks for.